**`sshHostAllowlist` changes that end nothing**

`sshHostAllowlist` is the setting that lists the SSH hosts Claude Desktop may connect to. Dropping a host from it normally ends the sessions running there, but the app ends nothing when it can't be sure of the list. Examples include deleting the whole key, a list supplied by a per-user Windows policy, a list from a configuration that the user applied locally, and a Linux configuration file containing a key unknown to that release. Taking out only a jump host (bastion) also leaves running sessions in place.